# Decision guide: where should a downloaded file go?

Some Claude API responses aren't necessarily parsed as JSON. For those, the Anthropic Java SDK has methods that hand back a binary `com.anthropic.core.http.HttpResponse`. A file download is one such method:

```java
HttpResponse response = client.files().download("file_abc123");
```

The content is available from `response.body()`. What you do with it depends on the destination. Below, `client` is an `AnthropicClient`, `params` holds the download parameters, and `path` is the target location.

**Choose `Files.copy` when the destination is a file on disk.** The call takes the body, a path, and a copy option.

```java
try (HttpResponse response = client.files().download(params)) {
    Files.copy(
        response.body(),
        Paths.get(path),
        StandardCopyOption.REPLACE_EXISTING
    );
} catch (Exception e) {
    throw new RuntimeException(e);
}
```

**Choose `transferTo` when you have an `OutputStream`.** Any `OutputStream` will do. This example happens to open one on a file.

```java
try (HttpResponse response = client.files().download(params)) {
    response.body().transferTo(Files.newOutputStream(Paths.get(path)));
} catch (Exception e) {
    throw new RuntimeException(e);
}
```

Both options open the response in a try-with-resources statement, so that part of the code doesn't affect the choice.

Failure of the request is also handled alike in both. If the connection fails or the API answers with an error, the SDK raises a subclass of `AnthropicException`. Those exceptions are unchecked, which means the Java compiler won't require a handler for them, and you decide where in your program to catch them.